Where does a session's history get stored, and where does an agent's command actually execute? In Claude Managed Agents the answers are two different places. Session history is kept, along with agents and sessions, by the part that also provides the API and drives the agent loop, which is called the service. Commands and file work happen in containers, VMs, or other isolated workspaces, which are called sandboxes. These are the two parts that you can host on your own infrastructure.